The `/imessage:configure` skill, part of the iMessage plugin for Claude Code, can be invoked directly by the user and does nothing beyond showing status. Any arguments passed to it go unused. Its frontmatter marks it as user-invocable and lists two allowed tools, file reading and `ls` commands:

```yaml
user-invocable: true
allowed-tools:
  - Read
  - Bash(ls *)
```